To use a different agent for just one Claude Code session, start it with the `--agent` flag, which wins over the saved choice for that session. The saved choice is a string naming a custom or built-in agent, such as `code-reviewer`. User, project, local and managed settings can all hold it, and it has no default value. Its key is `agent`:

```json
{
  "agent": "code-reviewer"
}
```